**Enterprise Grid connections compared with single-workspace connections**

An Enterprise Grid connection in Claude Tag sets up as many as 200 of the Grid's Slack workspaces, shortly after an organization owner makes it. A single-workspace connection sets up that one workspace when it is connected. Set up means that Claude Tag holds a settings record. For a Grid workspace that isn't set up, a lookup by Slack ID in the Claude Tag API (beta, Claude Enterprise only) returns `404`.